December 14, 2026 is the deadline for anyone who still has design work at claude.ai/design. On that date the separate site shuts down, so projects need to be moved into Claude or downloaded beforehand. Until then, people can keep opening and using the site as usual. The product in question is Claude Design, whose home is now Claude itself rather than the standalone version.